**Q: How can my code ask whether a Zoom Video SDK web session is being recorded right now?**

`getCloudRecordingStatus()` returns the current recording status. In the Zoom Video SDK for Web, you call it on the recording client obtained from `client.getRecordingClient()`. Compare the result with the `RecordingStatus` values imported from `@zoom/videosdk`: `RecordingStatus.Recording`, `RecordingStatus.Paused` and `RecordingStatus.Stopped`. The Zoom plugin's cloud recording guide, in Anthropic's knowledge-work-plugins repository, handles the three values with a switch:

```javascript
import { RecordingStatus } from '@zoom/videosdk';

const status = recordingClient.getCloudRecordingStatus();

switch (status) {
  case RecordingStatus.Recording:
    console.log('Currently recording');
    break;
  case RecordingStatus.Paused:
    console.log('Recording paused');
    break;
  case RecordingStatus.Stopped:
    console.log('Not recording');
    break;
}
```